**What a local funder search returns**

An after-school tutoring program in Fresno has lost a sponsor, and its coordinator, Luis, needs a list of possible funders for next week's board meeting. He wants enough detail on each one to explain why it made the list.

The Candid connector, available in beta to all paid Claude plan users, is built for grant discovery of this kind. After enabling it, Luis asks:

```
Find foundations in California that fund youth education programs.
```

Claude searches with a location filter and a subject filter. It returns matching foundations with three things attached: links to their Candid profiles, their mission focus, and transparency seal details. The seal, ranging from Bronze to Platinum, indicates how comprehensive each foundation's information is.